**Q: Why did the line breaks and indentation vanish from the file content in my relayed Claude Code approval prompt?**

Claude Code v2.1.211 or later sanitizes `description` and `input_preview`, the summary and argument fields of a permission request, before relaying them to a channel server (an MCP server bridging the session to an outside system). Each run of whitespace is folded to a single space, which flattens line breaks and indentation. Claude Code also neutralizes direction-override characters, invisible characters, and lookalikes of quotes and angle brackets. Clients before v2.1.211 relay `description` raw. Treat both fields as untrusted unless you control the client fleet.

Channels are in research preview, and Team and Enterprise organizations must explicitly enable them.